**Q: What if I answer the commercial-legal setup questions with something vague like "reasonable market terms"? And will it re-interview me every time?**

Expect a gentle push for specifics, and no repeat interview. The `cold-start-interview` skill in Anthropic's claude-for-legal repository warns Claude against writing a generic playbook (the record of your contract positions). Its sample nudge is: "Give me a number. When a vendor says 24-month cap, do you counter or sign?" It also warns against running the interview every session: Claude is to check the plugin config first, and if it is populated, setup is done. A further warning covers offers. Claude is told not to promise things the plugin's other skills can't deliver, and to check which skills exist before offering them.